An executive assistant is told to gather the proof for an upcoming review. Nobody can say which documents are required, which drive they are on, or how old they are.

Her three unknowns match a component of the compliance-tracking skill in Anthropic's Operations plugin, called evidence management. The skill defines it with three items:

- What evidence is needed for each control
- Where evidence is stored
- When evidence was last collected

In practice she records, for every control, the evidence it needs, its storage location and its most recent collection date. The skill, found in the GitHub repository anthropics/knowledge-work-plugins, also names evidence collection plans among the outputs that Claude is told to produce, and it places evidence collection timelines in the audit calendar component.